**Auditing changes to a workspace's zero data retention override**

Turning the zero data retention override on or off for a workspace leaves an entry in the Claude Compliance API activity feed. Switching it off produces `platform_workspace_inference_data_retention_disabled`, whose optional boolean `previous_value` gives the override's state just before the change. Switching it on produces `platform_workspace_inference_data_retention_enabled`, which has an optional boolean `previous_value` as well. Either activity names the affected workspace in `workspace_id`, and one request can fetch both:

```
GET /v1/compliance/activities?activity_types[]=platform_workspace_inference_data_retention_enabled&activity_types[]=platform_workspace_inference_data_retention_disabled
```